An administrator who wants to check how one OpenTelemetry destination is set up, whether it is enabled, and how its latest span deliveries went can get all of that from one Claude API call. Sending a GET request to `/v1/organizations/telemetry_destinations/{destination_id}` returns the destination's configuration, state, and most recent delivery results. This operation is named Retrieve a Telemetry Destination.